**I'm new to Zoom's granular OAuth scopes and the names look like a wall of colons. Is there a pattern to read them by?**

There is one. In the Zoom Meeting tables of the granular scopes reference that ships with the partner-built Zoom plugin for Claude, a scope name has colon-separated parts: a prefix, then an action, then a resource, and optionally a suffix. The action is one of `read`, `write`, `update` or `delete`, and the suffix, when present, is `:admin` or `:master`. The "Create a meeting" endpoint shows all three forms:

```
meeting:write:meeting
meeting:write:meeting:admin
meeting:write:meeting:master
```

Here the first `meeting` is the prefix, `write` is the action and the second `meeting` is the resource. Some endpoints list fewer forms than these three.